"Which API does this design use?" is the question that settles whether Claude can return structured references to supporting document passages. Asking which model it uses settles nothing, since all Claude models have the capability. A design built on the Messages API can use the feature, called citations, with any model. One built on Managed Agents cannot, because Managed Agents is marked Not available for citations.